**Annotated walkthrough: translating a hosted PDF brochure with Claude (Python)**

A travel company publishes a German brochure as a PDF on its website and wants an English draft. Document translation is one of the jobs that Claude's PDF support helps with, alongside analyzing financial reports, extracting key information from legal documents and converting document content into structured formats. Claude can be asked about the brochure's pictures, charts and tables as well as its text.

Because the file is already online, the Anthropic Python SDK can point the Messages API at it:

```python
import anthropic

client = anthropic.Anthropic()
message = client.messages.create(
    model="claude-opus-5-6",
    max_tokens=1024,
    messages=[
        {
            "role": "user",
            "content": [
                {
                    "type": "document",
                    "source": {"type": "url", "url": "https://example.com/brochure.pdf"},
                },
                {"type": "text", "text": "Translate the price table on page 2 into English."},
            ],
        }
    ],
)
print(message.content)
```

*The first block.* A `document` content block carries the PDF, and its `source` of type `url` says where the file lives.

*The second block.* The instruction travels as an ordinary `text` block in the same user message.

*What comes back.* The reply has `type` `message` and `role` `assistant`. The translation arrives as `text` blocks inside `content`, while `usage` reports `input_tokens` and `output_tokens`.

*When this call does not work.* Two conditions must hold. The platform has to allow URL sources, which rules out the ones that take base64 only, such as Amazon Bedrock. The organization must also still permit PDFs by URL, a setting that an admin can switch off in the Claude Console. Once it is off, the request fails with the error code `organization_media_urls_disabled`, and the brochure has to be sent as base64 data or by a Files API `file_id`.